**I looked through the `cma-server` namespace for the environment key after installing self-hosted Claude Managed Agents and found nothing. Where is it?**

Look in the namespace `cma`, where the dispatcher and sandbox pods run. Installing the `cma-server` Helm chart on Kubernetes creates the environment `default` and stores that environment's key in the Secret `cma-environment` in `cma`.

The Job whose log reports this does live in `cma-server`. Read the log with:

```bash
kubectl -n cma-server logs job/cma-server-environment-default
```

It prints one line that starts `filled Secret cma/cma-environment`. The text after `Secret` gives the location: the namespace `cma`, then the Secret's name.